Access Transparency, the record of human access to covered content by Anthropic personnel, does not require customer-managed encryption keys (CMEK). Attaching a key can, however, turn it on. For an organization with CMEK, safety preservation of content outside the customer's key emits a separate `cmek_preserve` event. That event arrives on the same Compliance API Activity Feed as `anthropic_access` events.